**Poller broke after a long pause**

*Question:* Our Compliance API job stores its last run time and sends it as `updated_at.gt`. It was switched off for six weeks, and now the first call returns 400. What changed?

*Answer:* Your stored timestamp aged out of the allowed window. With `order_by=updated_at` on the Claude Compliance API's `GET /v1/compliance/apps/sessions/remote`, which lists sessions that run in the cloud, the first-page `updated_at.gte` or `updated_at.gt` bound must fall within the last 30 days. An older bound returns a 400 `invalid_request_error`:

```text
With order_by=updated_at, updated_at.gte or updated_at.gt must be within the last 30 days. To read older sessions, use order_by=created_at.
```

Read the older sessions in the default order, `order_by=created_at`, and resume polling with a bound inside the 30 days.